# Feature spec: queueing what users type while tools are running

**Context.** Our chat app calls `claude-opus-5-6` through the Claude API with two tools: `web_fetch`, a server tool that the API executes, and `run_command`, a client tool that our backend executes. Commands can be slow, and users keep typing while they wait.

**When the queue is active.** The backend enters a "tools running" state whenever `stop_reason` is `tool_use`. That value is what the API returns when Claude stops for our client tools, including when a `web_fetch` call that has not run sits in the same response. We will not see `pause_turn` while a client `tool_use` block is awaiting our answer.

**Rule.** Text typed in this state is stored, not sent. The follow-up user message may hold `tool_result` blocks only. The user's text is delivered as a separate user message after the turn completes.

**Rejected alternative.** Appending the text after the results would save a request, but the API reads any block in that position as the end of the assistant turn. A `web_fetch` that Claude called directly then has no result, and the request fails with a 400 `invalid_request_error` saying the tool use "was found without a corresponding `web_fetch_tool_result` block".

**Resulting `messages` order**, when the continuation finishes the turn:

1. `user`: the original question
2. `assistant`: the first response, with both tool calls
3. `user`: the `tool_result` blocks
4. `assistant`: the continuation response
5. `user`: the queued text

Entries 2 to 4 accumulate exactly as in any other tool-use exchange, and they stay in the array, in that order, on later requests.